**The cosine similarity scale**

Cosine similarity scores how alike two embeddings (numerical vectors representing text) are, on a range from -1 to 1. A retrieval-augmented generation (RAG) pipeline for Claude relies on it to match a user's query with document chunks. Three values anchor the scale:

- 1.0: the vectors point in exactly the same direction and are very similar.
- 0.0: the vectors are perpendicular and unrelated.
- -1.0: the vectors point in opposite directions and are very different.